# Tutorial: one pypdf pattern for watermarks and passwords

Several recipes in the pdf skill from Anthropic's anthropics/skills repository share a shape. A `PdfReader` opens the document, a loop hands each page to a `PdfWriter` with `writer.add_page(page)`, and the writer saves a new file. The skill's Quick Reference table cites that same call when it names pypdf the best tool for merging PDFs, and it also assigns splitting, at one page per file, to pypdf.

A watermark changes what happens inside the loop. The first page of a separate watermark PDF is loaded once, and `merge_page` applies it to every page before that page joins the writer.

```python
from pypdf import PdfReader, PdfWriter

watermark = PdfReader("watermark.pdf").pages[0]
reader = PdfReader("document.pdf")
writer = PdfWriter()

for page in reader.pages:
    page.merge_page(watermark)
    writer.add_page(page)

with open("watermarked.pdf", "wb") as output:
    writer.write(output)
```

Password protection leaves the pages alone and adds a step after the loop. The `encrypt` call takes two arguments, a user password followed by an owner password, and it runs before the file is written.

```python
reader = PdfReader("input.pdf")
writer = PdfWriter()

for page in reader.pages:
    writer.add_page(page)

writer.encrypt("userpassword", "ownerpassword")

with open("encrypted.pdf", "wb") as output:
    writer.write(output)
```

Form filling is one more job for which the skill names pypdf, with pdf-lib as the alternative. For that task the skill tells Claude to read FORMS.md and follow the instructions there.